While mocking up a delivery app's infrastructure for Anthropic's Agent SDK workshop, Kenji labels his fictional systems "green", "yellow" and "red". Before running his agent in the freeform breakout, he checks whether those labels match what the tools expect.

They do not match the expected shape. The `ops` tool category describes systems in `services.json`, where `status` is one of `healthy`, `degraded` or `down`:

```json
[{"name": "...", "status": "healthy|degraded|down", "dependencies": ["..."], "current_alerts": ["..."], "last_deploy": "..."}]
```

Alongside `status`, each service object has a `name`, a `dependencies` array, a `current_alerts` array and a `last_deploy` value. Kenji replaces green with `healthy`, yellow with `degraded` and red with `down`. He saves the file in `02-breakouts/freeform/data`, next to the category's other two files, `alerts.json` and `runbooks.json`.